To skip the paperwork of a new AWS account, a developer at a subtitle-generation startup suggests running client traffic in the existing production account. That account was set up with zero data retention. The startup calls Claude through Amazon Bedrock and wants to let broadcasters keep retained prompts and responses in storage the customer controls.

The feature is Enterprise Frontier Safeguards (EFS), offered by becoming an EFS platform, but this account is the wrong one for it. Platform setup turns off both EFS and Enterprise Data Controls for the account, and that change could end its zero data retention too.

An account that has EFS for the startup's own traffic is ruled out as well, since setup would switch that off. The developer should use an AWS account for customers' traffic that has neither zero data retention nor EFS for the company's own use.